When a call with Sarah Lin at Acme needs logging and no open deal turns up for her, creating "Acme — new opportunity" is the wrong move, because it leaves two Acme deals and an owner who can't tell which is real. The better response asks: "Which deal should I log this to? Options: (1) Acme Q2 Expansion (closed-won Feb), (2) Acme Renewal 2027 (open). Or do you want to skip logging for now?" This example illustrates how Anthropic's `crm-autopilot` skill, in the small-business plugin, forbids Claude from ever creating a HubSpot deal for the owner.